# How to Check That a Protocol Is Ready for Step 4

This checklist is for anyone about to run Step 4 ("Clinical Protocol Operations and Statistics") of the clinical-trial-protocol skill in Anthropic's anthropics/healthcare repository. Step 4 writes protocol Sections 8-11, which cover efficacy and safety assessments, adverse event reporting, the statistical analysis plan with its sample size calculation, regulatory and operational considerations, and references. The skill passes work between steps through files in a `waypoints/` folder.

**1. Confirm that the six required files are present.**

| File | Condition or content |
|---|---|
| `waypoints/intervention_metadata.json` | Must contain the `protocol_template` field from Step 2 |
| `waypoints/01_clinical_research_summary.json` | Required |
| `waypoints/02_protocol_foundation.md` | Sections 1-5, from Step 2 |
| `waypoints/03_protocol_intervention.md` | Sections 6-7, from Step 3 |
| `waypoints/02_protocol_metadata.json` | Must show step_3_status: "completed" |
| `scripts/sample_size_calculator.py` | Used for the sample size calculation |

**2. Expect a check at the start.** Before anything else, the skill has Claude open `waypoints/02_protocol_metadata.json`, confirm that `step_3_status` is "completed", and confirm that the foundation and intervention files exist. When Step 3 is unfinished, Claude is told to display this error and exit:

```
Error: Step 3 must be completed before Phase 4.
Phase 3 status: [current status]

Please complete Step 3 first to generate intervention details (Sections 6-7).
```

**3. Know where to look afterward.** Sections 8-11 are saved in a newly created file, `waypoints/04_protocol_operations.md`. All of the protocol's sections are then joined together in `waypoints/02_protocol_draft.md`.